**Suppose an Inference hooks frame has a `content` object with a `type` my code has never met. Should I try to parse it anyway, or error out?**

Do neither; handle it as `not_sent`. Inference hooks, available only to Claude Enterprise organizations, specifies a fallback for this and three similar cases, so your AI security server can carry on and return a verdict:

| Unrecognized value | Treat as |
| --- | --- |
| `content` object `type` | `not_sent` |
| `sensitivity_labels` object `type` | `not_checked` |
| `source.client` | `null` |
| `reason` | `null` |

Erroring out would be worse than useless, because a non-200 response is a webhook failure rather than a deny.